Sofia automates IT changes for a retail chain. Her Go job has to change how an add-on is set up for installation in the company's Anthropic organization, and later undo that entry when a pilot ends.

The Anthropic Go SDK (anthropic-sdk-go) exposes this in beta as a plugin's installation settings, each addressed by a target, the last segment of the path /v1/organizations/plugins/{plugin_id}/installation_settings/{target}. `InstallationSettings.Update` sends POST to that path and returns `*anthropic.BetaPluginInstallationSetting`. `InstallationSettings.Remove` sends DELETE to it and returns `*anthropic.BetaDeletedPluginInstallationSetting`.

```go
// updateParams is an anthropic.BetaOrganizationPluginInstallationSettingUpdateParams
setting, err := client.Beta.Organization.Plugins.InstallationSettings.Update(ctx, target, updateParams)

// removeParams is an anthropic.BetaOrganizationPluginInstallationSettingRemoveParams
removed, err := client.Beta.Organization.Plugins.InstallationSettings.Remove(ctx, target, removeParams)
```

Sofia must pass the target as the positional string in both calls, not the plugin ID. The method that deletes a setting is named `Remove`, not `Delete`.